`/cwc-fix` is the command Agent Battle participants type in Claude Code when they are stuck during setup or their leaderboard row never appears. In this Claude Managed Agents Minecraft workshop from Anthropic, a missing row usually comes from a dead bot or a wrong `PARTICIPANT` name. A bot marked disconnected in the host's `/admin` panel is a separate case and reconnects automatically. If it stays down for more than 1 minute, that participant runs:

```bash
./setup.sh --restart
```